**Lab exercise: print a Claude Managed Agents reply as it arrives (Java)**

*Goal.* Send one instruction to an existing Managed Agents session and print the agent's text from the server-sent events (SSE) stream. A session is a run of a stored agent. The exercise assumes that `client` and `session` already exist, and the calls are made through `client.beta()`.

*Prerequisite.* Check the version of `anthropic-java` in the build. The loop below iterates the stream object directly, and that form needs Java SDK 3.3.0 or later.

*Step 1.* Open the stream in try-with-resources before anything is sent. The stream carries only events that occur after it opens, so a message sent first can produce events that the program never receives.

*Step 2.* Inside the block, build a user message with `.addTextContent(...)`, add it to `EventSendParams` with `.addEvent(...)`, and send it. Sending while the stream is open is the intended pattern, and the same `events().send(...)` call also carries tool confirmations.

*Step 3.* For each agent message, walk its content blocks. A block's `text()` is optional, so unwrap it with `ifPresent`.

```java
try (var stream = client.beta().sessions().events().streamStreaming(session.id())) {
    client.beta().sessions().events().send(session.id(), EventSendParams.builder()
        .addEvent(BetaManagedAgentsUserMessageEventParams.builder()
            .addTextContent("List the modules in this repo")
            .build())
        .build());

    for (var event : stream) {
        if (event.isAgentMessage()) {
            event.asAgentMessage().content().forEach(block ->
                block.text().ifPresent(textBlock -> System.out.print(textBlock.text())));
        } else if (event.isSessionStatusIdle()) {
            if (!event.asSessionStatusIdle().stopReason().isRequiresAction()) break;
        } else if (event.isSessionStatusTerminated()) {
            break;
        }
    }
}
```

*Limit.* This loop prints text and exits, but it answers no tool calls. An agent whose tool calls can pause for approval needs additional branches that send confirmations.